**Q: How do I force a retry of a dropped remote MCP server when I'm running Claude Code headless or through the Agent SDK?**

It depends on how the session runs. For a `claude -p` run, start the run again. For an Agent SDK session, reconnect the Model Context Protocol (MCP) server from your Agent SDK code.

Check authentication first. If the server needs you to sign in again and it appears in the output of `claude mcp list`, log in from your shell before retrying the connection:

```
claude mcp list
claude mcp login <name>
```

Replace `<name>` with the server's name. After the sign-in, rerun `claude -p` or reconnect from code.